The Zoho CRM connector lets Claude read, update, and configure a user's Zoho CRM through conversation, and the calls involved count toward the user's Zoho CRM API credits. The connector's Claude marketplace listing states this under its security and access heading, alongside the notes on OAuth sign-in and on role and permissions.